**Running a deep cloud code review from Claude Code**

When a change deserves a thorough look from multiple agents, Claude Code can run the review in a cloud sandbox. The first 3 runs are free on Pro, Max and Ultra, and later runs need usage credits. Giving it a PR reference targets that pull request, while a base branch or commit changes what the code is compared against. The preferred way to start it is `/code-review ultra`, and `/ultrareview [PR or branch]` works as an alias.